# Reading an agent definition line by line (Claude Managed Agents, TypeScript SDK)

The following call creates an agent for Claude Managed Agents with two skills, which are reusable resources of domain expertise that load on demand.

```ts
const agent = await client.beta.agents.create({
  name: "Slide Deck Agent",
  model: "claude-opus-5-6",
  system: "You prepare quarterly presentations.",
  skills: [
    { type: "anthropic", skill_id: "pptx" },
    { type: "custom", skill_id: "skill_abc123" },
  ],
});
```

**`client.beta.agents.create`.** Agent creation uses the beta header `managed-agents-2026-04-01`. The Skills API, which manages custom skill definitions, is a separate API that has left beta, so calls to it carry no beta header.

**`skills`.** This array attaches skills to the agent and is one of two routes by which skills arrive. The other is a GitHub repository mounted on the session. The agent draws on a skill automatically when the current task makes it relevant.

**`{ type: "anthropic", skill_id: "pptx" }`.** Anthropic ships pre-built skills for PowerPoint, Excel, Word and PDF tasks. A name is all that is needed to reference one.

**`{ type: "custom", skill_id: "skill_abc123" }`.** This entry points to a skill that the organization created through the Skills API. `version` is optional and was left out here, so it defaults to `"latest"`.

**How long the array may grow.** The limit is 500 skills, and it belongs to the session. If this agent shares a session with other agents, the skills are counted once across all of them against that single maximum.